**Worked example: three pages, how many incidents?**

The "Ship Your First Managed Agent" workshop sample (anthropics/cwc-workshops on GitHub) opens at 2am in a fictional e-commerce stack. Three pages, meaning alerts sent to the on-call engineer, fire inside half an hour: inventory is slow, checkout is slower and cart is throwing errors. The team's rules for the write-up are kept in the seed file `memory-seed/postmortem-conventions.md`. Following team conventions is something the workshop's SRE Agent gains in Part 3, when memory stores for team history and the agent's own notebook are added.

The findings below are hypothetical and serve only to show how the rules apply.

*Grouping.* Suppose the investigation shows that two of the pages come from the same root cause and the third comes from a different one. The file's rule is one incident per root cause, so the result is two incidents. The two related pages are written up together, and the second of them is listed as a symptom. The unrelated page becomes an incident of its own.

*Attribution.* Suppose the shared cause is a code change. Because the team's postmortems are blameless, the write-up refers to the change in the style "commit a1b2c3d", which is the file's sample hash. The person who authored the change is never named, and their email address stays out as well.

*History.* Suppose an older postmortem listed a follow-up that would have prevented this failure. In that case the conventions call for the new postmortem to state this and to include a link to the earlier incident.